**Are webhooks enough to monitor Managed Agents sessions?**

I subscribed to webhooks for my Claude Managed Agents sessions. I assume every notification reaches me, so I can skip polling entirely. Correct?

**Answer:** Not quite. Webhooks are the right starting point in Claude Managed Agents (beta): subscribe to the ones that signal a session needs attention, and check the signature on every delivery you receive.

However, you can miss a delivery. If the missed one was about a session that went idle waiting for your approval, you might not notice that it is waiting. Add a scheduled job that lists your sessions and inspects the idle ones. If your sessions use async tools, have that job also check `running` sessions for tool calls that are waiting for your answer.